During code review, a platform engineer notices that a colleague's request for a group record sends a version header, while an older script leaves it out. She wants to know whether the header is mandatory and what value to write.

On the Get RBAC Group endpoint of the Claude API, which fetches one RBAC Group by its ID, `anthropic-version` is an optional header whose value is a string. The older script has not omitted a required header. The reference example does send it, with the value `2026-10-21`:

```bash
curl https://api.anthropic.com/v1/organizations/rbac_groups/$RBAC_GROUP_ID \
    -H 'anthropic-version: 2026-10-21' \
    -H "Authorization: Bearer $ANTHROPIC_API_KEY"
```

If the team chooses to include the header, they can copy that line as written. Either way, the RBAC Groups API is open to Claude Enterprise organizations only.